# Five mistaken beliefs about the Claude Admin API key exception

The Claude Console setting **Allow API keys to perform sensitive actions** lets API keys send Admin API requests that change access, weaken protections, or move data. These misreadings of it are worth correcting.

**"It's a convenience toggle."** An admin is meant to enable it for two reasons: a tool has no way to send an access token, or an automated job must manage admins. While it's on, a leaked key can perform sensitive actions for anyone who finds it.

**"Deleting a leaked key ends the problem."** Someone with a leaked Console Admin API key could invite themselves as an admin. Deleting the key leaves that person in place.

**"We never enabled it, so it's off."** To avoid breaking existing scripts, Anthropic enabled it for some organizations. The Security page in the Claude Console shows the real state.

**"Flipping it leaves no trace."** A change appears in the Compliance API's Activity Feed. Look in `claude_organization_settings_updated` for an `api_key_sensitive_actions_enabled` update.

**"With it on, a Console Admin API key can do everything."** Some actions stay out of reach. The key can't set External Storage or human review on a workspace, which is done with `inference_data_privacy` in a workspace request. It can't create, edit, or remove an OpenTelemetry destination, or alter the workspaces that a destination covers. The `data_controls` requests are closed to it as well.